"That environment or repo isn't configured for Claude Code" is a reply Claude gives in Claude Tag when it can't reach a repository. For that reply, or a reported GitHub 403, check three things in order. First, the GitHub organization that owns the repository should show **Connected** at claude.ai/admin-settings/source-control. Second, the repository should appear in the **Claude's access** table on the channel's page. Third, if the 403 came on a push, pull request, or comment, the repository shouldn't be marked **Read-only**.